As a beta product enabled by the header `managed-agents-2026-04-01`, Claude Managed Agents provides managed infrastructure that takes the place of agent loop code you wrote yourself. The loop in question is the Messages API pattern: send `POST /v1/messages`, execute whatever tool calls come back, append the results to the conversation history, and send the request again. Most of that code is replaced after migration, though not all of it, since custom tools are still run by your client.